With Claude in Microsoft Foundry, the `ant` CLI addresses a model by the name of its deployment, passed to `--model`. That name is the model ID by default, so `--model claude-opus-5-6` fits a deployment that kept its default name. Directing requests to a Foundry resource takes the resource name and an API key issued in the Foundry portal. The name goes in `--foundry-resource` or `ANTHROPIC_FOUNDRY_RESOURCE`, and the key goes in `ANTHROPIC_FOUNDRY_API_KEY`:

```sh
export ANTHROPIC_FOUNDRY_RESOURCE=my-resource
export ANTHROPIC_FOUNDRY_API_KEY=...
```